The Vm Disk Cleanup plugin, listed on the Claude marketplace for Cowork session virtual machines (VMs) and Claude Code environments, removes four kinds of material according to its listing: caches, temp files, build artifacts and `node_modules`. The listing says the removal happens as a "phased cleanup", meaning the work proceeds in stages. This clearing is how the plugin is described as dealing with disk-full errors.